**Q: I'm new to this. If I want an AI agent to figure out on its own which Zoom tool to call, that's the MCP side rather than the REST side, correct?**

Correct. In the partner-built Zoom plugin for Claude, published in Anthropic's `knowledge-work-plugins` repository, the "APIs vs MCP Routing" guide has a decision matrix that sends this requirement to the `zoom-mcp` skill. On that route, the agent chooses tools contextually through MCP.

Four kinds of requirement share that row of the matrix: AI interaction, dynamic tool discovery, AI Companion workflows, and external AI interoperability. Your case is dynamic tool discovery. Deterministic work such as scheduled jobs and reporting sits in a different row and goes to `zoom-rest-api`.